**Syntax to remove the `multiagent` block from an agent entirely? I need it per SDK.**

For Claude Managed Agents (beta), send the field as null in an agent update. The raw JSON form is `"multiagent": null`, which clears the whole block. Leaving the field out does not clear it, because omitted fields are preserved. Each SDK spells the null differently:

* Python: `multiagent=None`
* TypeScript: `multiagent: null`
* Ruby: `multiagent: nil`
* Java: `.multiagent(Optional.empty())`
* C#: `Multiagent = null`
* Go: `Multiagent: param.NullStruct[anthropic.BetaManagedAgentsMultiagentParamsUnion]()`
* PHP: `requestOptions: ['extraBodyParams' => ['multiagent' => null]]`
* Rust: `.multiagent(Nullable::Null)`

To reset just one setting and keep the others, set that setting to `null` inside the block instead.